**If I hit Enter by accident at the token prompt, do I end up with a blank token file?** *Docker Compose, Claude Enterprise MCP tunnel, replacing a leaked connect token.*

Not with this command, which you run from the install's deployment directory:

```bash
(
  sudo -v && printf 'Connect token: ' && read -rs TOKEN; echo
  [ -n "$TOKEN" ] && printf %s "$TOKEN" |
    sudo install -m 0400 -o 65532 -g 65532 /dev/stdin data/connect-token &&
    sudo ls -l data/connect-token
)
```

The `[ -n "$TOKEN" ]` test means that `data/connect-token` is written only when the token isn't empty. The prompt uses `read -rs`, so the token isn't echoed as you paste it, and the parentheses run everything in a subshell. After a successful write, the listing shows the current time and a size above zero. Recreate `tunnel-client` next, then check its log.